**I turned sandboxing on in Claude Code, so every shell command Claude runs is contained, right? `/sandbox` only shows a Dependencies tab, but I figured that was normal.**

That tab appearing alone is a sign of failure. When `/sandbox` shows only the **Dependencies** tab, Bash sandboxing failed to start, and Claude's shell commands can run unsandboxed even though you turned the feature on. The other symptom of the same problem is `/status` listing `Sandbox not running`. Either one means you can't count on the sandbox's limits on where commands write and which hosts they reach. Read the reason for the failure that `/sandbox` or `/status` shows, fix it, and then restart Claude Code.